# The feature flag behind `claude import` in Claude Code

A feature flag is a value that switches a capability on or off. Claude Code uses one for `claude import`, the command whose import flow carries over configuration such as MCP servers, `CLAUDE.md` files, skills and commands, and subagents. Claude Code fetches the flag from Anthropic and caches it on disk. If the cached value is off when you run the command, no import begins. The command exits with code 1 and prints:

```text
`claude import` is not yet available in this build. Run `claude` and use /mcp or edit ~/.claude/settings.json directly.
```

Because the result depends on a fetched value, the message can appear even when the feature is available to you. A fresh installation on which nobody has started a session has not fetched the flag yet. Starting `claude`, waiting for the session to load, exiting, and running `claude import` a second time is the remedy in that case.

Other setups never fetch the flag. Any one of these settings turns off feature-flag fetching and leaves `claude import` unavailable:

- `DISABLE_TELEMETRY`
- `DO_NOT_TRACK`
- `CLAUDE_CODE_DISABLE_FEATURE_FLAGS`
- `DISABLE_GROWTHBOOK`
- `CLAUDE_CODE_DISABLE_NONESSENTIAL_TRAFFIC`

Older releases gave no such explanation. Before v2.1.222, a build with the import flow turned off treated the word `import` as a prompt and opened an interactive session instead of printing the message.